To see which round a long multi-agent proof attempt has reached, a user can open `state.md` in the run folder. When the judge, the sub-agent that sets the goal, has proved that goal and moves on to a stronger one, a copy of the proved result is placed in `result-so-far.md`. Both files come from a running `/math-proof:siege`, one of the two skills in Anthropic's math-proof plugin for Claude Code.